# Design note: which Claude API path our certificate lookup should use

**Context.** An internal tool needs to show the details of one CA certificate attached to a tunnel. Two families of tunnel endpoints exist in the Claude API: the Admin API endpoints at `/v1/organizations/tunnels`, and the Tunnels API under `/v1/tunnels`.

**Decision.** The new lookup is built on the Tunnels API. It calls Get Tunnel Certificate, which fetches one certificate by ID:

```
GET /v1/tunnels/{tunnel_id}/certificates/{certificate_id}
```

The call returns a `BetaTunnelCertificate` object, the API's representation of a CA certificate attached to a tunnel.

**Reasoning.** The Tunnels API supersedes the endpoints at `/v1/organizations/tunnels`. Those Admin API endpoints remain available during a migration window, so our existing scripts that call them can still reach them while that window lasts. Writing new code against superseded endpoints would add to the amount we have to move later.

**Risks.** The replacement is itself in research preview. It may change without a deprecation period, which means we can't plan on the current behavior being kept alongside a changed one. It also requires a specific beta header on requests:

```
anthropic-beta: mcp-tunnels-2026-06-22
```

**Consequences.** All Tunnels API calls go through one small module that owns the path, the beta header value and the parsing of `BetaTunnelCertificate`. If the preview changes, the edit happens in that module. The scripts that still use `/v1/organizations/tunnels` are tracked in a list so that they can be moved within the migration window.